**Jumping from a failing case to its trace without the full viewer**

Finding the conversation behind a low-scoring eval case does not require the full hill-climb viewer. A per-case row shows how the primary metric moved across rounds and links out to the trace files, while a summary table gives the overall picture. This layout is what `/claude-api hillclimb` gets from the lite builder, `build-report-lite.mjs`. The scores file `trajectory/scores.tsv` is produced in this setup just as it is with `build-report.mjs`.